A school IT developer clones a standard desktop image for an agent that updates class rosters. The image comes with a command window, a "run program" box, and an app menu, none of which the roster job uses.

With the computer toolset, in beta in the Claude Python and TypeScript SDKs, he should remove them. Terminals, run dialogs, and launchers stay off the desktop unless the task needs one. When one has keyboard focus, the `type`, `key`, and `hold_key` tools run whatever Claude types, and a click can start a program.

Suppose a later task does require a terminal. Two precautions then apply. He asks a person before keyboard input and before clicks, using `confirm`, the approval callable passed to his driver, the class that operates the desktop. He also isolates the desktop so that a command can reach no further than the task needs.